If a tunnel stack's tunnel client can't connect and all of its routes stop working after routes were added to an MCP tunnel in Claude Enterprise, count the routes. For example, 99 routes for MCP servers plus 2 for OAuth authorization servers make 101, since authorization server routes are part of the total. That is one more than the maximum of 100 routes on a tunnel.